**Q: First time trying a Claude Cookbook notebook! How do I get the "Cost Optimization on the Claude API" one going? I was planning to just hit Run All.**

Think before using Run All: going top to bottom costs about $40 in API credits, so live runs are recommended only when you want to experiment with the inputs.

For setup, create a `.env` file in the notebook's directory containing your Anthropic API key:

```
ANTHROPIC_API_KEY=your-anthropic-api-key
```

Next install the dependencies, which include Anthropic's Python SDK:

```
%pip install --upgrade anthropic matplotlib pillow python-dotenv
```

Then load the `.env` file and create the client:

```python
import anthropic
from dotenv import load_dotenv

load_dotenv()
client = anthropic.Anthropic()
```